`setup.extraEnv` and `tunnel.client.extraEnv` are the two places in `values.yaml` where a Helm install of a Claude Enterprise MCP tunnel receives the forward proxy's address. Merge an `HTTPS_PROXY` entry into both, and reuse keys that already exist, such as `tunnel`. If Argo CD manages a running stack, turn off automated sync until you verify the result.

```yaml
setup:
  extraEnv:
    - {name: HTTPS_PROXY, value: "http://proxy.example.corp:3128"}
tunnel:
  client:
    extraEnv:
      - {name: HTTPS_PROXY, value: "http://proxy.example.corp:3128"}
```